Under MCP revision 2026-07-28, JSON-RPC requests originate only at the client and JSON-RPC responses originate only at the server, while notifications may come from either side. A server-initiated request or a client-sent response has no place in this revision's message patterns. Delivering the permitted traffic to the correct party is a MUST-level duty of every Model Context Protocol transport binding, such as stdio or Streamable HTTP.